**Editing the provider block doesn't move Terraform to another workspace**

Imagine a Developer API key scoped to a staging workspace, and a provider block edited to name the production workspace. The Anthropic Terraform provider won't act in production; it stops with an error, since the credential determines the workspace. Only an organization-scoped personal or service account key follows the block's choice, and even then the run fails when the key can't use the named workspace. For all other credentials that allow it, checking is the whole role of `workspace_id`.